To remove something in Managed Agents (beta), first check which kind of resource it is. A session resource, a file, a skill, or an individual memory cannot be archived, so the one available method is `delete`. An environment, session, vault, credential, or memory store leaves a choice between `archive` and `delete`. The Go SDK follows the same split: `client.Beta.Sessions.Archive` and `client.Beta.Sessions.Delete` both exist, but session resources have only `client.Beta.Sessions.Resources.Delete`.